**List Organization Rate Limits on Google Cloud (Anthropic managed)**

On Google Cloud (Anthropic managed), List Organization Rate Limits is reached through `claude.googleapis.com`. The URL names your project with `$ANTHROPIC_GOOGLE_CLOUD_PROJECT`, continues with `locations/global/claudeOrganization/invoke`, and ends in `/v1/organizations/rate_limits`. The bearer token comes from `gcloud auth application-default print-access-token`, and the response lists the organization's Messages API rate limits.

```bash
curl https://claude.googleapis.com/v1/projects/$ANTHROPIC_GOOGLE_CLOUD_PROJECT/locations/global/claudeOrganization/invoke/v1/organizations/rate_limits \
    -H 'anthropic-version: 2026-10-21' \
    -H "Authorization: Bearer $(gcloud auth application-default print-access-token)"
```